`with Anthropic() as client:` uses the Anthropic Python SDK's client as a context manager, which closes the HTTP client automatically when the block exits. It is one of two ways to close the client yourself, the other being a call to `.close()`. Code that does neither falls back on the default behavior: the underlying HTTP connections are closed whenever the client is garbage collected.

```python
from anthropic import Anthropic

with Anthropic() as client:
    message = client.messages.create(
        model="claude-opus-5-6",
        max_tokens=1024,
        messages=[{"role": "user", "content": "Hello, Claude"}],
    )

# HTTP client is automatically closed
```